No teammates showing up after a request to spawn them can trace back to the task itself: it may not have been complex enough to justify a team of separate Claude Code instances. The choice of whether to spawn rests with Claude, which looks at the task it was given. This applies to agent teams, the experimental Claude Code feature that is active only after `CLAUDE_CODE_EXPERIMENTAL_AGENT_TEAMS=1` is set.